**Q: Now that the Claude API can fall back on the server, there's no reason left to retry refusals on my side, right?**

There are still cases for it. Server-side fallback (beta, `server-side-fallback-2026-07-01`) reruns a refused request on another model inside one API call, but two other approaches remain useful.

Client-side fallback has the SDK perform the retry. Pick it when you want the SDK in charge, or when server-side fallback isn't offered for your model or platform. The server-side feature is available on the Claude API and on Claude Models on Google Cloud (Anthropic managed), for a specific set of models.

The other approach is a retry that you write. When your app's own logic determines which model should go next, your app resends the refused request to the model that it chooses.